For a dental-lab order tracker, a developer wants a single default rule for the Claude agent's tool calls, one that can stop a call and ask the application first.

The `auto` permission policy in Claude Managed Agents fits. In the PHP SDK (`beta` namespace, examples need 1.0.0+), the policy goes into the default config, which goes into the toolset's `defaultConfig:` argument:

```php
BetaManagedAgentsAgentToolset20260401Params::with(
    defaultConfig: BetaManagedAgentsAgentToolsetDefaultConfigParams::with(
        permissionPolicy: BetaManagedAgentsAutoPolicy::with(),
    ),
    configs: [
        BetaManagedAgentsWebFetchToolConfigParams::with(enabled: false),
        BetaManagedAgentsWebSearchToolConfigParams::with(enabled: false),
    ],
)
```

This entry belongs in the `tools:` array of `$client->beta->agents->create()`, and the classes come from `Anthropic\Beta\Agents`. A call can now pause for approval, so the code that streams the session's events has to answer it. It answers `deny` when nobody is watching, and never gives a blanket `allow`.